`low`, `medium` and `high` are three settings of the effort parameter, which controls how many tokens Claude spends on a response and is set as `output_config.effort` in the Messages API. With Claude Opus 4.7, `low` is efficient but works best on short, scoped tasks, and a task with several sections should come with an explicit checklist at that level. `medium` fits the average workflow that wants good results at reduced cost. `high` serves advanced use cases that still weigh intelligence against token consumption, and it often gives the best balance of quality and token efficiency.